**Q: I'm new to building agents for Claude Code plugins, and mine do quite different jobs. One reviews pull requests, one writes tests, and one checks things. Is there a separate starting prompt for each kind?**

There is. The plugin-dev toolkit in Anthropic's claude-plugins-official repository has a reference, system-prompt-design.md, with system prompt templates sorted by agent type. Pattern 1 is for analysis agents, which analyze code, PRs or documentation, so it fits your pull request reviewer. Pattern 2 is for generation agents, which create code, tests or documentation, and it matches your test writer. Pattern 3 is for validation agents, which validate, check or verify, and it suits your third agent. All three templates use the same five parts: responsibilities, process, quality standards, output format and edge cases.